Software engineers will become much more expensive, and expertise in what good looks like and in how to plug the pieces together will matter more. This prediction is framed as a hypothesis by the person who made it, Nicole Hedley of Headstart. She stated it in Anthropic's customer case study on Headstart, an AI-native software development company that defaults to Claude for most coding tasks.